**`git worktree remove --force --force` for Claude Code before v2.1.260**

This Git command lets you delete a kept Claude Code background session on versions before v2.1.260, where the `claude rm` refusal for unpushed commits named no branch or commits and offered no discard route. Remove the worktree at the path the refusal printed, then delete the session:

```bash
git worktree remove --force --force <path>
claude rm <id>
```

Git requires `--force` twice because the worktree is locked. Uncommitted changes are lost, while the branch and its commits survive.